**Self-test: threshold compaction in the Claude Messages API (beta)**

**Question 1.** A developer describes threshold compaction as a separate call that is made whenever a summary is wanted. What is wrong with that description?

*Answer.* Threshold compaction is automatic. The token threshold is set on ordinary requests, and the API summarizes older context partway through a request once input tokens reach it.

**Question 2.** Which of these fit the feature's ideal uses: (a) a companion chat that users keep open for weeks, (b) a single short classification request, (c) an agent making many rounds of tool calls?

*Answer.* Options (a) and (c). The ideal uses are multi-turn chats in which users stay for a long period, and task-oriented prompts whose follow-up work, often tool use, might exceed the context window.

**Question 3.** A request enables compaction on `claude-opus-5-6` at the `max` effort level with `max_tokens=16000`. What should change?

*Answer.* Claude Opus 5.6 writes long summaries, and 16,000 is its general minimum. At `xhigh` or `max` effort, the limit should be at least 64,000 and the response should be streamed.

**Question 4.** Name the supported models.

*Answer.* The Haiku models are `claude-haiku-4-5-20251001` and `claude-haiku-5-5`. The Sonnet models are `claude-sonnet-4-6`, `claude-sonnet-5`, `claude-sonnet-5-5` and `claude-sonnet-5-6`. The Opus models are `claude-opus-4-6`, `claude-opus-4-7`, `claude-opus-4-8`, `claude-opus-5`, `claude-opus-5-5` and `claude-opus-5-6`. The Mythos models are `claude-mythos-preview`, `claude-mythos-5`, `claude-mythos-5-1` and `claude-mythos-5-2`. The Fable models are `claude-fable-5`, `claude-fable-5-1` and `claude-fable-5-2`.